## `tool_runner` and `@beta_tool`: the two streaming switches

`client.beta.messages.tool_runner(...)` is the beta helper in the Claude API's Python SDK that runs the loop of model turns and tool calls. Streaming it involves two settings. `stream=True` goes to the runner and makes each turn arrive as a stream of events. `eager_input_streaming=True` goes to the `@beta_tool` decorator on each tool, so that the tool's input streams as Claude generates it.

```python
@beta_tool(eager_input_streaming=True)
def write_file(path: str, contents: str):
    ...

runner = client.beta.messages.tool_runner(..., stream=True)
```

With eager streaming on, the server does not validate the tool's input.